`target/construct.fasta` holds the design construct for the Binder Gauntlet sample in Anthropic's life-sciences repository. The construct is residues 18–132 of human PD-L1 (UniProt Q9NZQ7), which is the IgV domain, 115 residues long. The sample's fetch script, `fetch-sample.sh`, writes that slice from the full-length sequence. Every candidate binder is refolded against this chain.